**Q: Do I have to put my Anthropic API key in my code when I create the client? I thought that was the only way.**

No, there are two ways. You can pass the key through the `api_key` parameter when you create the Anthropic client, or you can set the `ANTHROPIC_API_KEY` environment variable. When no key is passed, the client uses `ANTHROPIC_API_KEY` by default, so with the variable set you can leave the key out of your code.

Both methods appeared in the evaluation output of the Claude Cookbook's Retrieval Augmented Generation guide (July 2, 2024), where one accepted answer illustrated them with Python and TypeScript examples.